Processing users wouldn't expect, data that could enable discrimination, merging datasets that were not collected together, children's data, and new or novelly used technology: any of these five signs suggests a Privacy Impact Assessment is worthwhile even if not strictly mandatory. Claude is instructed to research whether, under the regime that applies, any one of them triggers a mandatory assessment by itself. The list appears as "strong indicators" in pia-generation, a skill in the privacy-legal plugin of Anthropic's claude-for-legal repository.